The foreword of Anthropic's Claude Cowork deployment guide, titled "The evolution of AI at work," describes a gap in how companies use AI. It says that AI has been on every board agenda for two years and that engineers are power users, yet most of an organization still uses AI like a chatbot: "ask a question, get an answer, go do the work yourself."